**Q: I'm new to this. I ran `/code-review` from Anthropic's Code Review Plugin on my draft pull request and got no review at all. Did I break something?**

Probably not, because drafts are skipped on purpose. As its first step, `/code-review` checks whether a review is needed, and it automatically skips pull requests that are closed, draft, trivial (including trivial automated PRs) or already reviewed. A run can also come back empty for another reason. The plugin scores each issue from 0 to 100 for confidence and reports only those at 80 or above, so it skips the output when no high-confidence issues are found.